# Code review: upgrading an internal tools repository to Python SDK 1.2.0

The change under review upgrades the Claude Python SDK to 1.2.0. The repository calls `client.beta.files` and `client.beta.skills`, and it has a few raw HTTP scripts for enterprise administration.

**Comment 1: response parsing for files and skills.** From this upgrade, `client.beta.files` no longer sends the `files-api-2025-04-14` beta header, and `client.beta.skills` no longer sends `skills-2025-10-02`. They return the same shapes as `client.files` and `client.skills`. Please check every parser written against the beta shapes. A request that still sends one of those headers keeps receiving the beta shapes, so a helper that adds a header by hand will get different results from the SDK default. The same change shipped in TypeScript SDK 0.122.0, Go SDK 1.68.0, Java SDK 2.59.0, Ruby SDK 1.67.0, and C# SDK 12.44.0.

**Comment 2: the cleanup job.** It calls `client.beta.skills.delete()`. In Python SDK 1.2.0 that method deletes a Skill together with all of its versions. Confirm that the job is meant to remove whole Skills, including older versions that someone may want to keep.

**Comment 3: a renamed type.** The beta Messages type for the container Skill reference has a new name. Update imports and annotations:

```diff
- BetaSkill
+ BetaContainerSkill
```

**Comment 4: the HTTP scripts.** They omit the `anthropic-version` header. Send it on every request to the Claude Enterprise endpoints of the Admin API (user management and spend limits), the Claude Enterprise Analytics API, and the Compliance API, as in the rest of the Claude API.